`workspace_human_review_disabled` is an error code that Claude Managed Agents returns with a 400 status. It usually appears on creating a session or sending a session a message in a workspace that can't run sessions because Anthropic Human Review is off. That review is the one in which a small Anthropic team examines automated safety monitoring findings. The error isn't guaranteed: in some workspaces the request succeeds and the session fails when it runs. A workspace with Anthropic Human Review on avoids these limits.